**Q: Can I control which teams get the Salesforce in Claude plugin, and whether it's optional?**

Yes. As a Primary Owner or Owner of the Claude organization, find Salesforce Marketplace and choose an installation preference for the groups you want using the plugin. There are three preferences:

- installed by default
- available for install
- required

Do this after your Salesforce admin has requested access through AgentExchange and completed the setup instructions in the acceptance email. Choosing a preference is only half of enabling the plugin, because you also have to configure the Salesforce MCP connector before members can use it. Salesforce in Claude is in beta on all paid Claude plans, for organizations that Salesforce approves through its beta sign-up.